When Claude reaches the point of actually writing a 1–3 item formative check for a math standard, the rules it works from sit in one reference file. That stage is the build, Step 4 in SKILL.md of the `k12-check-for-understanding` skill, and its complete instructions are in `references/math.md`. Anthropic publishes the skill in the GitHub repository anthropics/k12-teacher-skills, at the path `plugin/skills/k12-check-for-understanding/references/math.md`.